**Dedupe and stale guard in `projectEvent`**

`projectEvent`, an event-plane example in the Zoom plugin (anthropics/knowledge-work-plugins), builds a dedupe key from the event name, `event_ts` and the meeting object's `uuid` or `id`, and returns early if that key was seen. Its stale event guard marks and skips any event older than the stored `lastEventTs`. Dedupe entries last 86400 seconds.

```ts
const dedupeKey = `${evt.event}:${evt.event_ts}:${evt.payload?.object?.uuid || evt.payload?.object?.id || 'unknown'}`;
const seen = await dedupe.get(dedupeKey);
if (seen) return;
```

```ts
if (evt.event_ts < current.lastEventTs) {
  await dedupe.put(dedupeKey, { stale: true }, 86400);
  return;
} // stale event guard
```